**What can be set on a desktop-only agent?**

A music school wants Claude to arrange lesson slots in an old desktop calendar, with no web browsing involved. Before writing the driver, the developer lists what he needs: switch off some actions, ask a person about others, and add a field to the tool definition sent to the API.

The computer toolset class, in beta in the Python and TypeScript SDKs, takes exactly three constructor options, and they match that list:

- `configs` sets which members, the individual tools, are enabled.
- `confirm` is the callable that approves or refuses each call.
- `tool_configs` (TypeScript: `toolConfigs`) holds fields for the `tools` entry.

The browser toolset class shares these three and adds others of its own. A computer driver that implements `type`, `key` or `hold_key` needs `confirm`. Without it the constructor raises a configuration error, unless `configs` turns those tools off.